**Review Guide: Diagnosing an Off-Brand Draft with the Brand Voice Plugin**

Tribe AI's Brand Voice plugin for Claude Cowork validates AI-generated content against brand guidelines. Its brand-voice-enforcement skill has a reference file titled "Voice Constant, Tone Flexes," which defines voice as the brand's unchanging personality and tone as the formality, energy and technical depth that adapt to context. That file identifies four common mistakes in enforcement, and each one can be turned into a review question.

| Question about the draft | Mistake named in the file |
|---|---|
| Is every brand trait turned up fully? | Applying all voice attributes at maximum intensity |
| Did a style request alter the brand's personality? | Confusing voice with tone |
| Does it read like boxes being ticked? | Rigid enforcement over natural flow |
| Was the reader considered? | Ignoring the audience |

**If the draft reads like ticked boxes:** the likely problem is rigid enforcement. The skill treats brand guidelines as principles and says they aren't a checklist. Its standard is that content should feel natural rather than mechanically assembled, so satisfying the guidelines at the cost of flow counts as an error.

**If the draft overlooks its reader:** the remedy lies in tone. The skill's example contrasts a CTO with a VP of Sales, observing that the same voice can sound very different to each. Tone flexes, meaning changes to formality, energy and technical depth, are how the skill says to handle that gap, while the voice itself stays constant.